**Q: We're a small shop with an ordinary AWS account. Which Claude models can any Bedrock customer use?**

Six models have open access on `bedrock-mantle`, Amazon Bedrock's endpoint for Claude's Messages API, meaning they are available to all Amazon Bedrock customers:

| Model | ID to send |
| --- | --- |
| Claude Fable 5.1 | `anthropic.claude-fable-5-1` |
| Claude Fable 5 | `anthropic.claude-fable-5` |
| Claude Opus 4.8 | `anthropic.claude-opus-4-8` |
| Claude Opus 4.7 | `anthropic.claude-opus-4-7` |
| Claude Sonnet 5 | `anthropic.claude-sonnet-5` |
| Claude Haiku 4.5 | `anthropic.claude-haiku-4-5` |

Your AWS account still needs Amazon Bedrock model access enabled for whichever of these you plan to call. Bedrock decides criteria model by model, so for a Claude model outside this list, look at the Amazon Bedrock model access page in the AWS console.